The `content` property of a `ClaudeServerToolActivity` describes a single call to a server tool, one of the tools (web search, web fetch, code execution) that run on Anthropic's infrastructure. For a web search it holds the `query` and, once they arrive, the search results. In Claude for Foundation Models (Swift package, beta, OS 27 betas), `session.transcript.claudeServerToolActivities` gives you the activity for every such call in the conversation.

```swift
for activity in session.transcript.claudeServerToolActivities {
  if case .webSearch(let search) = activity.content {
    print("Searched for \(search.query)")
  }
}
```